`chat-on-message` fires in the Zoom Video SDK for Web when a chat message is received. The events reference in the partner-built Zoom plugin for Claude gives its payload six fields: `id`, `message`, `sender`, `receiver`, `timestamp` and the boolean `isPrivate`. The `sender` object has `userId`, `name` and an optional `avatar`. The `receiver` is either an object with `userId` and `name` or the string `'everyone'`.

```typescript
client.on('chat-on-message', (payload: {
  id: string;
  message: string;
  sender: { userId: number; name: string; avatar?: string };
  receiver: { userId: number; name: string } | 'everyone';
  timestamp: number;
  isPrivate: boolean;
}) => {});
```